A freelance developer named Tomasz is building a study-group app where students sign in with their Zoom accounts and approve access on a consent screen. Once a student clicks Authorize, he needs a list of exactly what was granted.

This flow is Zoom User OAuth, and the permissions are scopes. According to the Zoom plugin's OAuth scopes-architecture guide, from the partner-built plugin in Anthropic's knowledge-work-plugins repository, the granted scopes arrive in the `scope` field during the token exchange. The field is a single string with spaces between entries, so splitting on a space produces an array:

```javascript
const { access_token, scope } = tokenResponse.data;
console.log('Granted scopes:', scope.split(' ')); // ['meeting:read', 'user:read', ...]
```

With the array in hand, Tomasz can see each granted scope, such as `meeting:read` for viewing a user's own meetings, as a separate item.